**Q: One of the beta values on my Terraform-managed Anthropic agent is no longer accepted by the API. How do I recover?**

Correct the list first, then apply without a refresh. On the Anthropic Terraform provider's `anthropic_beta_agent` resource, the `betas` argument is a list of strings sent in the `anthropic-beta` header, alongside `managed-agents-2026-04-01` (always sent) and the provider's own `betas`. When the API stops accepting one of those values, edit the `betas` list in your configuration so that it is correct, and run:

```
terraform apply -refresh=false
```

The `-refresh=false` flag is part of the documented fix. A change to the `betas` list alone updates the agent resource in place.